After finishing an extraction run, a research data manager wants the results on disk, ideally in her project folder, so she can load them into her analysis later. Where do they go, and can she pick the location?

She can. In the healthcare plugin of Anthropic's anthropics/healthcare repository, the clinical-note-extract skill tells Claude to offer, below the review table, to write two things: `records.json` and the review itself. The proposed location is:

```
~/.claude/data/healthcare/clinical-note-extract/<run-id>/
```

The alternative is a path of the user's choosing. The skill frames this as an offer, so the data manager can accept that directory or name her project folder. The review is the form meant for a clinical reviewer to verify line by line, and the structured JSON is what the review step hands off.